Implicit usings, switched on by `<ImplicitUsings>enable</ImplicitUsings>` in a `.csproj`, are assumed by sample code for the Anthropic C# SDK. `dotnet new console` enables the setting, so projects created that way can take Claude API samples as written. A project file without the line needs explicit imports, limited to the ones that the code actually uses:

```csharp
using System.Linq;
using System.Collections.Generic;
using System.Threading.Tasks;
using System.IO;
```